**Q: Reviewing a teammate's Python code for Claude Managed Agents async tools, I see `max_retries=100` on one request. That looks excessive. Should I flag it?**

Leave it if the request answers a tool call. In a Managed Agents session, a call that depends on your client waits until it has an answer: a `user.tool_confirmation` for an approval, or a `user.custom_tool_result` for a custom tool. If the request carrying that answer fails and is abandoned, the call stays open. For that reason Anthropic's example client for async tools routes both kinds of reply through one helper with extra retries, applied to that request through `with_options`:

```python
def send(reply) -> None:
    client.with_options(max_retries=100).beta.sessions.events.send(session.id, events=[reply])
```

The `user.message` that starts a turn is sent in that example with a plain `client.beta.sessions.events.send`.